**I've run on-call for years, so I'm curious how the incident skill in Anthropic's Engineering plugin structures things. What's the sequence, and what happens first?**

The incident-response skill in Anthropic's Engineering plugin lays out four phases in a fixed order: Triage, Communicate, Mitigate and Postmortem. Phase 1, Triage, has three tasks. Severity is assessed on a scale from SEV1 to SEV4, where SEV1 means the service is down for all users and SEV4 means a cosmetic or low-impact issue. The affected systems and users are identified. Roles are then assigned, and the skill lists them as IC (the common abbreviation for incident commander), comms and responders.